**My web server spawns a task per request, and each task currently constructs its own Claude client. Fine, or should I share one?**

Share one. With the Anthropic Rust SDK (the beta `anthropic` crate), the guidance is to build a single `Client` and clone it wherever it's needed, such as once per task.

There are two simple constructors. `Client::from_env()` is the zero-argument form, and `Client::new(key)` is for when you hold the API key yourself and want to pass it explicitly.

```rust
use anthropic::Client;

let client = Client::from_env()?; // built once at startup
let for_task = client.clone();    // handed to a task
```